**Q: My understanding is that the `_claim-parse` and `_constructions` tabs only show up on patent charts from /claim-chart, while `_gaps` shows up either way. Right?**

Yes. In the litigation-legal plugin of Anthropic's claude-for-legal repository, the /claim-chart skill's spreadsheet includes a `_gaps` sheet that lists every row in the `gap`, `needs-evidence` or `needs-discovery` state, along with what is still needed for each. Patent mode alone adds two further sheets. The `_claim-parse` sheet holds the element decomposition, meaning the breakdown of the patent claim into its elements. The `_constructions` sheet records the disputed terms and the constructions that were assumed for them. A civil element chart has neither of those two sheets.